Confusing pre-deal and post-deal share counts leaves accretion/dilution computed on the wrong base. A merger model can also omit transaction fees from sources & uses, leave out foregone interest on cash, fail to phase in synergies, or carry a purchase price allocation that is out of balance. When a workbook is identified as a merger model in a whole-workbook audit, these five are the type-specific bugs named by `audit-xls`, a skill in the earnings-reviewer plugin of Anthropic's GitHub repository anthropics/financial-services.